A logistics company has its main operation in one city and a small storage site in another. Devon, the office administrator, is filling in the details for the company's Claude Enterprise plan and hesitates over which of the two locations to enter for invoicing. All the staff who use Claude work at the main operation.

The billing address on a Claude account should represent the primary place of business that receives the product. For Devon's company, that points to the main operation rather than the storage site. The choice matters because the billing address determines how taxes are calculated on Claude purchases.

On an Enterprise plan, as on a sales-assisted Team plan, Devon can enter the address himself in Settings > Billing > Billing Addresses. The change takes effect immediately for future invoices.